Three friends share an office: one sells industrial pumps, one has just started a company, and one advises hospitals on scheduling. Each has a document due to an outside reader this week, and they ask whether one way of publishing pages from Claude would suit all three.

The Claude marketplace listing for Send, a plugin that publishes HTML created in Claude as a sharable link, addresses each role. For sales and sales engineers it lists technical presentations that explain products or services, request for proposal (RFP) responses, technical documentation for products, and quoting prices, credit terms and bid specifications. Founders are pointed to communications materials, offering documents and marketing materials. Consultants, it says, can document findings, prepare recommendations, create client presentations of plan details, and draw charts and graphs for technical reports.

The pump seller's bid, the founder's offering document and the adviser's findings all appear on those lists.